An IT administrator at a law school receives a request to buy licenses for the civil rights clinic. Before placing the order she wants a recommendation on which subscription level suits the clinic's client files.

The README of Claude for Law School Clinics, the legal-clinic plugin in Anthropic's claude-for-legal repository, does not choose for her. It treats the account tier for client confidentiality, Team vs. Enterprise, as an open question that each clinic's IT and ethics review has to settle. The decision therefore belongs to her office together with whoever conducts the clinic's ethics review.

The README adds one statement alongside that question: "Cowork's desktop architecture processes data locally." Cowork is Claude Cowork, one of the products in which the repository's plugins can be installed.